**Returning extra data with an allow or deny answer**

A Claude Enterprise organization's AI security server, which answers Anthropic's Inference hooks requests with allow or deny, can include fields of its own next to the documented ones, since unknown fields are simply skipped. Size is the constraint to watch, because Anthropic stops reading at 64 KiB. Send the answer without compression and directly from the configured URL, as Anthropic follows no redirect and pays no attention to cookies. These rules govern the verdict response body. In this example, `my_rule` is a custom field that Anthropic ignores:

```json
{"action": "allow", "my_rule": "default"}
```